A backend developer at a recruiting agency has Zoom notifications arriving and must work out which interview each one concerns and what happened. In the meeting-events example of the partner-built Zoom plugin (anthropics/knowledge-work-plugins), the webhook body supplies `event` and `payload`, and the meeting ID is taken as `String(payload.object.id)`. A switch then routes four events to their own handler functions: `meeting.started`, `meeting.ended`, `meeting.participant_joined` and `meeting.participant_left`. Any other event falls to the default branch and is logged as unhandled.

```javascript
const { event, payload } = req.body;
const meetingId = String(payload.object.id);

switch (event) {
  case 'meeting.started':
    await handleMeetingStarted(meetingId, payload);
    break;
  case 'meeting.ended':
    await handleMeetingEnded(meetingId, payload);
    break;
  case 'meeting.participant_joined':
    await handleParticipantJoined(meetingId, payload);
    break;
  case 'meeting.participant_left':
    await handleParticipantLeft(meetingId, payload);
    break;
  default:
    console.log(`Unhandled event: ${event}`);
}
```